Copying tunnel tokens and generating certificates yourself can be avoided when deploying Claude Platform MCP tunnels (research preview) with Helm. The chart's setup component can obtain the tunnel token, create the CA and server certificate, register that CA with Anthropic, and save the results in a Kubernetes Secret. It authenticates to the Tunnels API by trading the cluster's projected ServiceAccount token through a Workload Identity Federation rule. This mode is called programmatic access, and it is the recommended option.